**Writing a response handler. Which fields reveal that a safety classifier fired, and why?**

Two fields do. Claude Fable 5.2 runs safety classifiers, and a request they decline comes back with `stop_reason: "refusal"`. Alongside it, a `stop_details` object names the policy area that fired. The HTTP status is 200, so the status code alone can't distinguish a refusal from a normal answer.

For accounting, a refusal that arrives before any output always counts against your rate limits. Whether that refusal is billed is a separate matter that depends on its refusal category, so your handler shouldn't mark every early refusal as free or every one as charged.